The Zoom plugin is a partner-built Claude plugin kept in the anthropics/knowledge-work-plugins GitHub repository, under `partner-built/zoom-plugin`. It is meant for planning, building and debugging Zoom integrations. One of its skills, zoom-apps-sdk, carries an API reference at `references/apis.md` that lists the methods of `@zoom/appssdk`, the Zoom Apps SDK package, organized by category. The categories include Initialization, Context APIs, Authorization APIs, Meeting Action APIs, UI APIs, Media APIs, Communication APIs and Layers APIs.